`.autoPager()` in the Java SDK turns a Claude Admin API list result into something a for-each loop can run over across all pages. For the members of an Anthropic organization, it is chained onto `client.beta().organization().users().list(params)`, where every accessor is a method call and `params` is a `UserListParams` object made with a builder. Java SDK releases from August 26, 2026 on include the Admin API.

```java
var params = UserListParams.builder().limit(10).build();
for (var user : client.beta().organization().users().list(params).autoPager()) { /* ... */ }
```